**Which Agent Sandbox API version is my Helm release of the sandbox chart using? I'm fairly new to Helm. This is self-hosted Claude Managed Agents on GKE, and our release isn't called `cma`.**

Print the release's manifest and find the `SandboxTemplate` object in it. That object's API version is your answer. For a release named `cma` in the namespace `cma`, the command is:

```bash
helm get manifest cma --namespace cma
```

Swap in your own Helm release name and namespace. The check is per environment, so repeat it for every environment's install of the sandbox chart.

Seeing `v1alpha1` means that you need to migrate, because GKE's automatic upgrades replace that API with `v1beta1`. This is the install-side check only. The cluster's Agent Sandbox CRDs have stored versions that you inspect separately, and `v1alpha1` in either place calls for the migration.